Museums buy audio-guide scripts from a small studio whose writing tool runs on Claude through Google Cloud. The studio wants every retained prompt and response in its own bucket, and its developer plans to check settings only on the project that sends traffic, although she linked two.

Enterprise Frontier Safeguards (EFS), in beta (Preview in Google Cloud's terms), stores retained data in the platform's own Cloud Storage bucket. Before enrolling, she has to confirm that Google's data retention setting and data sharing setting are both off for Claude models in every linked project, so both of hers count. If either setting is left on, Anthropic can retain that project's requests outside her bucket.

New projects start with both off. For others, a `setPublisherModelConfig` call turns them off per project, model, and endpoint. Cyber Verification Program users ask their Anthropic account team before changing either setting.